Anthropic's pptx skill, a set of PowerPoint instructions for Claude in the anthropics/skills repository, recommends dark/light contrast across a deck and describes a "sandwich" structure for achieving it. In that structure the title slide and the conclusion slide have dark backgrounds, and the content slides between them have light ones. The skill also gives an alternative: commit to dark backgrounds throughout the deck for a premium feel.